**Can I hand Claude Code the output of one of my VS Code terminals? The terminal's title has a space in it, in case that matters.**

You can, and the space does matter. In the prompt box of the Claude Code VS Code extension, type `@terminal:` and follow it with the terminal's title, swapping each space for an underscore. For a terminal titled "dev server", you would type:

```
@terminal:dev_server
```

This adds that terminal's output to your prompt as context. A title with no spaces goes after `@terminal:` just as it is.